Getting an existing Zoom Virtual Agent web campaign into a native app does not call for a new campaign address: the same campaign URL is loaded in Android/iOS WebView containers. Bridge handlers are injected next, covering three things: exit, common commands and `support_handoff`. This pair of steps is the mobile stage of the "Virtual Agent Campaign Web and Mobile Wrapper" use case in the Zoom plugin, a partner-built Claude plugin in anthropics/knowledge-work-plugins.